Hannah is a student in her first week with Claude Code, and she keeps a sticky note of key combinations on her monitor. A classmate said that a question mark brings up help, yet when she typed one at the end of a half-written request, it simply appeared in her sentence.

Both experiences are correct, because the result depends on whether the prompt holds text. On an empty input, typing `?` toggles Claude Code's shortcut help panel: one press opens it and another closes it. When the input already contains text, `?` is inserted as an ordinary character, which lets her end questions with normal punctuation.

To look up a shortcut, Hannah presses `?` before she starts typing her request, while the prompt is still empty.